**The 10 ms stdin window**

Ten milliseconds is the longest that the `ant` CLI for the Claude API waits for data on standard input. It looks once, and when no data has shown up within that time it skips stdin entirely. A generator script that takes longer to print its first output therefore goes unread. That timing is the reason to avoid feeding `ant` from a live process in either of these forms:

```sh
python3 gen.py | ant ...        # pipe
ant ... < <(python3 gen.py)     # process substitution
```

Use input that exists before `ant` launches, such as a file redirect or a heredoc.